# Questions and answers: what the task-management skill does with your files

**Where does this skill come from?**
It is part of the productivity plugin in Anthropic's GitHub repository anthropics/knowledge-work-plugins. Its purpose is simple task management through one shared file, `TASKS.md`.

**Who is allowed to edit `TASKS.md`?**
Both Claude and the user can edit it.

**Does the skill put any other file in my working directory?**
It can add `dashboard.html`, a visual dashboard for managing tasks and memory. The first time you interact with tasks, the skill tells Claude to see whether that file exists in the current working directory. Only if it is missing is Claude to copy it there from `${CLAUDE_PLUGIN_ROOT}/skills/dashboard.html`.

**How will I know the dashboard was added?**
Claude is instructed to inform you with this message: "I've added the dashboard. Run `/productivity:start` to set up the full system."

**If Claude summarizes a meeting, will tasks appear in my list automatically?**
The skill says they should not. While summarizing meetings or conversations, Claude is to offer to add what it finds, namely commitments you made, action items assigned to you and follow-ups that came up. It is told to ask first and not to auto-add anything without your confirmation.

**What changes when I report that something is finished?**
After "done with X" or "finished X", Claude is to find the matching task, switch `[ ]` to `[x]`, strike it through as `~~task~~`, add the date of completion and move it into the Done section.